To keep long sessions small, a cooking-class assistant on Claude Sonnet 5.5 rewrites old messages. Some conversations then fail with a 400 containing ``Invalid `signature` in `thinking` block.``, while others pass.

The history-editing check for preserved thinking covers Claude Sonnet 5.5 thinking blocks. It fails when the system prompt, tool list or an earlier message changed after a block was produced. With `prefix_mismatch_behavior` unset, a failing request might or might not get the 400, so a passing request proves nothing.

Retrying the same body never clears the error. One fix is to resend with `thinking.block_binding.prefix_mismatch_behavior` set to `"drop_block"` under the beta `thinking-binding-controls-2026-08-01`, available on the Claude API, Claude Platform on AWS, Bedrock and Vertex (Foundry is unconfirmed). Claude Sonnet 5.5 accepts `block_binding` only with thinking on, and pairing it with `between_tools`, the thinking-off setting, returns a 400.